**Q: If a developer copies one of our approved Claude Code mods and keeps its name, I assume it slips past `allowManagedModsOnly`?**

It doesn't. Under that option, which limits mods to the organization's and the built-in ones, the `sec-default` plugin reads the tier the Claude Code CLI pins on the hooks module and nothing the module says of itself. Plugins a person installs sit in the `user` tier, and a person's copy carrying an organization mod's name is still there, so it stays out.

The same rule can affect your own plugins. An organization's plugin that no list seats is in the `user` tier too. With `allowManagedModsOnly` on, it loses its hooks module and keeps its command hooks.